### In-flight status line scripts get cancelled

An in-flight status line script, meaning one that Claude Code has started and that has not yet finished, is cancelled if a new status line update triggers while it is still running. This affects slow scripts behind the status line, the custom bar at the bottom of Claude Code that shows a shell script's printed text. Since output is displayed only after the script exits with code 0, a run that is cancelled before finishing does not get its text shown.